Which route should a solar installer's reporting agent use to reach a panel-monitoring service? The vendor ships a command-line client and an SDK, both of which read an API key from an environment variable, and the developer has found no tool server for it.

An `environment_variable` credential in a Claude Managed Agents vault fits this case. It suits any service that authenticates through an environment variable: CLIs, SDKs or direct `curl` calls from the `bash` tool. The sandbox holds a placeholder that is swapped for the real secret as the request leaves, so the client must send the secret verbatim in the request, in a header or the body. This credential type is not yet supported on self-hosted sandboxes. There, register a custom tool: your own application, which holds the key, runs an allowed `agent.custom_tool_use` call and returns `user.custom_tool_result`.